**Measuring a cleanup**

Sofia leads a team that is pruning an aging e-commerce backend with Claude Code. She wants to show that the effort deletes more than it writes, and to see which model did the editing. Her current method is skimming diffs on Fridays.

Claude Code's OpenTelemetry export includes a counter suited to this, `claude_code.lines_of_code.count`, which increments when code is added or removed. Besides the standard attributes found on every metric, it carries two of its own:

- `type` is either `"added"` or `"removed"`.
- `model` identifies the model that made the change, for example `claude-sonnet-5`.

Sofia turns on the export:

```bash
export CLAUDE_CODE_ENABLE_TELEMETRY=1
export OTEL_METRICS_EXPORTER=otlp
```

In her metrics backend she groups by `type` to compare additions against removals, then by `model` to split each figure.